**Where to put or find an MCP group charter**

To read the charter of a Model Context Protocol (MCP) group, or to decide where a new one belongs, first check whether the group is an interest group or a working group. Both kinds keep their charters on GitHub, in the repository `modelcontextprotocol/modelcontextprotocol`. An interest group's charter goes at `docs/community/interest-groups/<name>.mdx`, while a working group uses `docs/community/working-groups/<name>.mdx`. The placeholder `<name>` is replaced with the name of the group.